One fifth-grade classroom holds readers at several levels, and Ms. Lindqvist needs a version of the same passage for each group. The AI drafts she gets look polished, yet some miss the students they were meant for, and she has no routine for catching that.

The Description-Discernment loop is the method that fits, and it is taught in the Claude Academy course "AI Fluency for pK–12 educators." It pairs two of the four competencies in the 4D Framework and is aimed at creating high-quality outputs. Learners use the loop to create and evaluate differentiated instructional materials, which is the job in front of her. The three-lesson part "Using AI responsibly" gives her practice in context-rich prompting and critical evaluation on the kinds of tasks educators face every day.